**Empty output earned points**

While testing an eval for a Claude API application, a developer submits blank responses and sees them graded as passing. That result means the grader is too lenient. Had the developer submitted the reference answers and seen them rejected, the conclusion would differ: something in the harness or the grader is broken. The blank-response trial, which should fail, is a null baseline, and the reference-answer trial, which should pass, is an oracle.